**Q: I've been burned by worksheets with wrong keys. Does the `k12-lesson-plan-creation` skill actually instruct Claude to check its math answers?**

It does. The math guidance in this skill, from Anthropic's k12-teacher-skills repository, tells Claude to verify the exit ticket and every answer key by working the problem. Two things are checked. First, the stated answer has to be the one the problem actually produces. Second, the operation count has to match the standard being taught. The example given is that a one-step-equation lesson exits on a one-step equation. The instruction covers every key in the materials, so practice problems are included along with the exit ticket.